**Agent Skills on the Messages API: a short primer**

An Agent Skill is a package of task-specific instructions and files that Claude loads when they are relevant. Anthropic supplies pre-built skills, including `pptx`, `xlsx`, `pdf` and `docx`. To see which skills are available, call `GET /v1/skills`, which takes no beta header.

On the Messages API, skills are switched on through the `container` parameter, used alongside the code execution tool. Managed Agents is a separate surface. A Messages API request with skills involves no `client.beta.agents`, no `sessions` and no `environments`.

Each request needs three parts, and each part has its own job:

| Part | Value | Purpose |
|---|---|---|
| Method | `client.messages.create(...)` | Sends the request with no beta header |
| `container` | `{"skills": [{"type": "anthropic", "skill_id": "<id>", "version": "latest"}]}` | Selects the skills available inside the execution container |
| `tools` | `[{"type": "code_execution_20260521", "name": "code_execution"}]` | Runs the skill, since skills execute via code execution in the container |

The `skills` list and the tool depend on each other. The list determines which skills the container offers, and the code execution tool is how they run. All three parts are required on every request that uses skills, so a follow-up call repeats them.

For a spreadsheet task in Python, the two parameters read:

```python
container={"skills": [{"type": "anthropic", "skill_id": "xlsx", "version": "latest"}]},
tools=[{"type": "code_execution_20260521", "name": "code_execution"}],
```

Replacing `xlsx` with `docx`, `pdf` or `pptx` selects a different pre-built skill.